An ID that shows who performed an operation in Anthropic's beta API for memory stores can point to something that no longer exists. The user, service account, API key or session may have been deleted after the operation took place. This is possible because the actor is captured when the operation happens and receives no later updates. The type with this behavior is `BetaManagedAgentsActor`.